**Docfarm collaboration tools, names please? Anything else in the list that isn't about hosting or editing?**

Docfarm, a Claude marketplace plugin for hosting and sharing AI-built documents, lists four tools whose names concern collaboration: `invite_collaborator`, `list_shared_with_me`, `read_shared_doc` and `propose_edit`. They sit alongside the listing's statement that teammates can be invited via email to view, comment or edit from any AI agent they use. Outside the hosting, tracking, editing and collaboration groups, the plugin also provides two more tools, `draft_followup` and `whats_possible`.